A publishing pipeline cannot upload a new plugin, add a version, promote a version, or roll members back to an earlier one during an outage of a Claude Enterprise organization's customer-managed encryption key. The Plugins API rejects these creates, version creates, and served-version changes with HTTP `400`, and the error code is either `cmek_key_network_blocked` or `cmek_key_disabled`.